**The rolling cache marker and stored history**

The rolling marker is the cache breakpoint that the commerce-agents reference agents place on the newest persisted message, on the outgoing request only:

```python
build_request_messages(messages, rolling_breakpoint=...)
```

According to Anthropic's commerce-prompt-caching skill, saving that marker into the stored conversation breaks cache hits, because the conversation then gains one marker per turn. The skill also warns against editing or dropping an earlier message: doing so rewrites the messages span of the cache and invalidates signed thinking blocks.